Having the Baton plugin installed and having its hooks run on a given machine are separate things to verify. A user who asks "is Baton working?" needs an answer about the second. Baton, the persistent-memory plugin for Claude Code, covers cases like this with a skill that tests whether the hooks really run and reports the last time each one did. That skill is named `baton-doctor`.